**When must a user prove they own an existing account?**

An email match alone doesn't always justify linking a first-time Sign in with Claude (beta) user to an account in your product. Sometimes the person has to log in to the matching account one time as proof of ownership, and an already logged-in browser doesn't count as that proof. Logging in to a different account results in no link. At other times you can use the matching account directly. The ID token's `email_verified` claim picks the path: `true` skips the login, and a missing claim requires it.